# Questions and answers: libraries, directory listings, and members in Claude Enterprise

These answers concern admin permissions in Claude Enterprise custom roles, which are assigned to groups and apply to members whose role is set to "Custom."

**Which permission lets someone maintain the organization's shared skills and plugins?**
Libraries at the Manage level. It allows adding, editing, and removing organization-shared skills, plugins, and connectors. At the View level, the member can only see organization plugins and skills, marketplaces, publish requests, and connectors.

**Does a Libraries manager also need Directory management?**
No. Managing Libraries already includes directory management.

**What does Directory management grant, and can it be view-only?**
It cannot be view-only, because the area has no View level. Manage lets a member submit and manage directory listings and view observability for listings that the organization has published.

**Which area lets a team lead invite a new colleague?**
User Management at the Manage level, which covers inviting members, changing member roles, removing members, and managing pending invitations. With View, the lead gets the Members page in read-only form and cannot add, edit, or remove anyone.

**How can an administrator tell which role gives a member a particular connector?**
Select "View effective role" from the "⋮" menu on the member's row in Organization settings > Members, then open the Connectors tab. Each connector appears with its effective permission level and the role that grants it. The option shows only for "Custom" members who have at least one custom role assigned through a group.

**Can the connector level be adjusted in that view?**
No, the view is read-only. Changing a member's access means editing the roles assigned to that member's groups.